# Which CMEK setup path applies to your Claude product?

Customer-managed encryption keys (CMEK) let a key that you hold in Google Cloud KMS protect data in Claude. The Google Cloud preparation is shared, but the Claude side depends on the product.

| Product | What the key covers | Where you add it |
|---|---|---|
| Claude Platform | A workspace that you attach it to | **Encryption keys** on the Claude Console's Data retention page, or the Admin API |
| Claude Models on Google Cloud (Anthropic managed) | Same steps as Claude Platform | Claude Console, opened from Google Cloud |
| Claude Enterprise | The entire organization, with a limit of one key | **Data and privacy** under **Organization settings** in claude.ai |

**If you want a script** on Claude Platform, use the Admin API for adding and attaching the key in place of Console clicks.

**If you work in the Console** and see no **Encryption keys** section, the fix is to select **Organization** from the top dropdown menu.

**If you run Claude Enterprise and only want a trial**, do it in a separate organization. Adding the key disables or alters some features for all users, and the decision is final: the organization's key can't be taken out or exchanged for another.

**If you run Claude Platform**, the point of no return is attaching the key to a workspace, which likewise allows no removal and no replacement.

In both Claude Platform and Claude Enterprise, deleting the key leaves data that Anthropic can't recover.